An organization may want to be the only party that can re-open paths for reading in the Claude Code sandbox, while read blocks from any settings file still count. Claude Code supports that split: `allowRead` comes from managed settings alone, and `denyRead` is still combined from all scopes loaded for the session. Turn it on by setting `sandbox.filesystem.allowManagedReadPathsOnly` to `true` in managed settings, its only valid scope. It is `false` unless changed.